**My `SessionStart` hook in Claude Code records the model name, but people switch models halfway through. How do I keep the record current?**

Add a `PostModelSwitch` hook, which runs after the session's model changes. It is the way to follow the model as it changes during a session. A `SessionStart` hook can receive a `model` field, but that event belongs to the start of the session, so it can't tell you about later switches.

The field names differ on the switch events. `PreModelSwitch` (which runs before a requested model switch) and `PostModelSwitch` receive `from_model` and `to_model` instead of `model`. Have your `PostModelSwitch` script read `to_model` to update the record, and `from_model` if you want the previous one as well.